# Practice problems: diagnosing a Linked billing integration

Each problem concerns an app that uses Linked billing, a beta feature of Claude Platform OAuth for charging Claude API requests to a customer's Claude organization.

**Problem 1.** A deploy changes the `redirect_uri` sent in the code exchange, the call that trades an approval code for tokens, and the exchange returns `invalid_grant`. You correct the value a minute later. Can you reuse the code?

*Answer.* No. A wrong redirect URI uses up the code, and so does a wrong PKCE verifier. The customer must approve again.

**Problem 2.** An exchange returns `invalid_grant` although the URI and verifier are both correct. What remains?

*Answer.* The code either expired or had already been used.

**Problem 3.** A request has the `anthropic-user-profile-id` header with the profile that holds the customer's connection. What else makes the customer pay?

*Answer.* The `user-profiles-billing-2026-10-01` beta header, and `billing_policy` in the body with the value `{"type": "billing_policy", "bill_to": "user_profile"}`.

**Problem 4.** A cache bug puts customer B's profile ID on a request billed for customer A. Both customers are linked. Which error appears?

*Answer.* None. Anthropic bills B's organization, which is why the profile ID needs checking on every request.

**Problem 5.** A customer is well below their cap for your app, yet requests fail with `linked_organization_spend_limit_reached`. How is that possible?

*Answer.* Reaching the cap is only one of three triggers. The organization may have hit its own monthly spend limit, or its account may hold no credit that can pay.